**Sending fewer tools to a Managed Agents session can only make it more locked down, right?**

Not necessarily, because a shorter `tools` array can leave the session less restricted. In Claude Managed Agents, `sessions.update()` replaces the whole array, and the restrictions live inside its entries. The agent toolset carries `default_config`, which holds its permission policy, and `configs`, which holds per-tool settings such as a disabled `web_search`. Each custom tool carries its own `permission_policy`.

If you trim those fields away while shortening the list, the policy reverts to `always_allow` and the web tools come back on. To remove a tool safely, delete only that tool's entry and send every remaining entry with its settings intact. The session has to be `idle` for the update.